**Code review: Create External Key on Claude Platform on AWS**

A teammate submitted this curl call to register an AWS KMS key as an external key config on Claude Platform on AWS:

```bash
curl https://api.anthropic.com/v1/organizations/external_keys \
    -H 'Content-Type: application/json' \
    -H 'anthropic-version: 2026-10-21' \
    -H "Authorization: Bearer $ANTHROPIC_API_KEY" \
    -d '{
          "type": "aws",
          "kms_arn": "arn:aws:kms:us-east-1:111122223333:key/abcd1234-5678-90ab-cdef-000011112222",
          "user_profile_id": "uprof_01SDCCSbTxrXDpWc1phhtcfK"
        }'
```

**Host.** The URL belongs to the direct Claude API. Claude Platform on AWS uses `aws-external-anthropic.$AWS_REGION.api.aws` with the same path.

**Authentication.** Replace the Bearer API key with AWS SigV4 signing, which uses an access key ID, a secret access key and a session token header.

**Workspace header.** Add `anthropic-workspace-id` next to the content type and version headers, which can stay as written.

**Body shape.** Nest `type` and `kms_arn` inside `provider_config`. Leave `user_profile_id`, which binds the key to a customer's user profile, at the top level.

The revised call:

```bash
curl https://aws-external-anthropic.$AWS_REGION.api.aws/v1/organizations/external_keys \
    -H 'Content-Type: application/json' \
    -H 'anthropic-version: 2026-10-21' \
    --aws-sigv4 "aws:amz:$AWS_REGION:aws-external-anthropic" \
    --user "$AWS_ACCESS_KEY_ID:$AWS_SECRET_ACCESS_KEY" \
    -H "x-amz-security-token: $AWS_SESSION_TOKEN" \
    -H "anthropic-workspace-id: $ANTHROPIC_AWS_WORKSPACE_ID" \
    -d '{
          "provider_config": {
            "kms_arn": "arn:aws:kms:us-east-1:111122223333:key/abcd1234-5678-90ab-cdef-000011112222",
            "type": "aws"
          },
          "user_profile_id": "uprof_01SDCCSbTxrXDpWc1phhtcfK"
        }'
```

Before merging, confirm that the ARN is not an alias ARN, since Claude Platform on AWS rejects those. If the key were the organization's own rather than a customer's, it would need to be a single-Region key, and `user_profile_id` would be omitted.